`messages.create(stream=True)` and `messages.stream()` are two ways to stream from the Claude API with the Anthropic Python SDK. The helper, `messages.stream()`, is the recommended choice: it accumulates state and offers `text_stream` and `get_final_message()`. The `messages.create(stream=True)` form fits when the program only needs the raw event iterator and wants lower memory use. Its cost is that no final message is built up for the caller.

```python
for event in client.messages.create(
    model="claude-opus-5-6",
    max_tokens=64000,
    messages=[{"role": "user", "content": "Summarize the rules of go"}],
    stream=True,
):
    print(event.type)
```